Thirty minutes, then one hour, then every two hours is the schedule on which Claude Code 2.1.239 repeats check-ins about long-running background work, replacing a fixed 30-minute repeat. A related fix in that version keeps a session's active goal when the session is picked again from this picker:

```bash
claude --resume
```

Both behaviours belong to the `/goal` command.